`k12-lesson-plan-creation`, Anthropic's lesson-planning agent skill, makes explicit scientific uncertainty a non-negotiable for grades 9–12 science. According to the skill, high-quality high school science acknowledges three things: where models break down, where data is limited, and what remains genuinely unknown. Its stated reason is that treating scientific knowledge as settled facts undercuts the epistemic goal of the standards.